Hana's Windows app for remote choir rehearsals loops over every singer and asks for their video one right after another. Some tiles stay blank, and the failure callback keeps handing her the value 6.

In the Zoom Video SDK for Windows, `onVideoCanvasSubscribeFail` reports a `ZoomVideoSDKSubscribeFailReason`, and 6 is `ZoomVideoSDKSubscribeFailReason_TooFrequentCall`. The name says it: her subscribe calls are coming too often. The Windows Video SDK reference in the partner-built Zoom plugin (anthropics/knowledge-work-plugins) gives the remedy directly: add `Sleep(200)` between subscribe calls.

Inside her loop, that means pausing after each subscription:

```cpp
IZoomVideoSDKCanvas* canvas = user->GetVideoCanvas();
canvas->subscribeWithView(hwnd, aspect, resolution);
Sleep(200);
```

A related problem can also appear as SDK error code 8, `Call_Too_Frequently`, whose common cause the same reference describes as needing a `Sleep()` between calls.